**Q: I'm cleaning up old Managed Agents sessions from Python. Is deleting my only option, or can I archive them?**

Both options exist as separate beta methods in the Anthropic Python SDK, and each needs only the session ID.

Deletion is `client.beta.sessions.delete(session_id)`. It sends DELETE `/v1/sessions/{session_id}` and returns a `BetaManagedAgentsDeletedSession`.

Archiving is `client.beta.sessions.archive(session_id)`. It sends a POST to `/v1/sessions/{session_id}/archive` and returns a `BetaManagedAgentsSession`, the same type that `client.beta.sessions.retrieve` gives you.

Because the two return types differ, a cleanup function that calls either method has to expect a deleted-session object in one case and a session object in the other.

```python
archived = client.beta.sessions.archive(session_id)
deleted = client.beta.sessions.delete(other_session_id)
```